**Diagnosing a rejected tool request on Haiku 4.5 in Bedrock**

Suppose a request with tools goes to an older Amazon Bedrock deployment of Claude Haiku 4.5 and the response is a 400. One known cause, also seen with Sonnet 4.0/4.5 and Opus 4.5/4.6 deployments, is the field for fine-grained tool streaming, `eager_input_streaming`. The error is easy to overlook as a suspect, because the feature is GA on all five Claude platforms and Bedrock's listing of the field covers every model.